**Q: How do I tell that old tool results were actually dropped on a given request, and how much that saved?**

Look at `response.context_management.applied_edits`. When tool-result clearing (the Claude API feature that drops old, re-fetchable tool output) fires, each edit there can carry `cleared_tool_uses`, the number of tool results cleared, and `cleared_input_tokens`, the number of tokens freed. The Python agent loop in the Claude Cookbook context engineering notebook reads them defensively to log clearing events:

```python
cm = getattr(response, "context_management", None)
if cm is not None and getattr(cm, "applied_edits", None):
    for edit in cm.applied_edits:
        cleared_uses = getattr(edit, "cleared_tool_uses", None)
        cleared_toks = getattr(edit, "cleared_input_tokens", None)
```

Since `getattr(..., None)` can yield `None` for either field, the loop falls back to printing just "applied" when no token count is available.